Suppose an MCP (Model Context Protocol) server wants an LLM to answer "What is the capital of France?" in at most 100 tokens, hinting at `claude-3-sonnet` and setting intelligence priority to 0.8 and speed priority to 0.5. It sends the client a `sampling/createMessage` request, a method that SEP-2577 deprecates from version 2026-07-28. The model choice stays with the client regardless of the hint.

```json
{"method": "sampling/createMessage", "params": {"messages": [{"role": "user", "content": {"type": "text", "text": "What is the capital of France?"}}], "modelPreferences": {"hints": [{"name": "claude-3-sonnet"}], "intelligencePriority": 0.8, "speedPriority": 0.5}, "systemPrompt": "You are a helpful assistant.", "maxTokens": 100}}
```